**Do not resend `initial_events` after a sandbox fails to start**

Resending opening messages is the mistake to avoid when a sandbox fails to start in a new session with an `s3_mount` or `s3_object` resource. Whatever the session accepted through `initial_events` is retained. The session exists even without a running sandbox, because the request only attempts the start and returns without waiting. These rules describe Create Session in Anthropic's beta API:

```
POST /anthropic/v1/sessions
```